**Broadcasting a JSON message over the Zoom Video SDK command channel**

Broadcasting a typed JSON message to every participant takes four steps in the Windows Video SDK example of the partner-built Zoom plugin. First the type and payload are stored as `root["type"]` and `root["data"]` on a `Json::Value`. Next the object is serialized with `Json::StreamWriterBuilder` and `Json::writeString`. The resulting narrow string is then widened, and finally it goes out through `SendToAll` on a `CommandHandler`, the example's wrapper around the command channel.

```cpp
Json::StreamWriterBuilder builder;
std::string jsonStr = Json::writeString(builder, root);
std::wstring wideStr(jsonStr.begin(), jsonStr.end());

handler->SendToAll(wideStr);
```

The function that performs this sequence is `SendJsonCommand(handler, type, data)`.